**Q: I approved Fable usage credits from my device over Remote Control yesterday. Is that approval remembered for my later Claude Code sessions?**

No. An answer given on your device lasts only for that one session. Answering remotely works for the mid-session Fable usage-credits prompt when Remote Control is connected in an interactive terminal session, and it needs Claude Code v2.1.323 or later.

The choice is saved for later sessions under different conditions: you're signed in with `/login`, and you choose to continue on Fable at the terminal or in VS Code. If you want Claude Code to remember your consent to bill Fable to usage credits, give the answer in one of those two places.